Where do the calls for creating, listing or archiving Claude Platform workspaces live in an Anthropic SDK? Start at the client, go to the organization, then to workspaces. Java and Rust developers write both steps as method calls, `client.organization().workspaces()`. PHP uses arrows, `$client->organization->workspaces`. In C# and Go the names are capitalized, giving `client.Organization.Workspaces`. The general form, which Python uses, is `client.organization.workspaces`. All of them lead to the workspace endpoints of the Admin API, which need Admin API credentials.